A team lead is writing onboarding notes for new backend hires. One step asks them to install a Claude Code plugin that comes from a marketplace, a source that plugins are installed from, which fresh machines haven't added yet. His draft has two separate instructions, and newcomers keep skipping the first.

One command can replace both. Claude Code 2.1.275 (September 17, 2026) added a `--marketplace` option to the plugin install command:

```
/plugin install <plugin> --marketplace <source>
```

The hire puts the plugin's name in place of `<plugin>` and the marketplace's source in place of `<source>`. Claude Code then offers to add that marketplace before it installs the plugin. Because this is an offer, the lead's notes should tell people to accept it when it appears.